A two-person platform team at an architecture firm is connecting its drawing-archive MCP server to claude.ai. Neither has run a certificate authority (CA), and they expect days of manual certificate work.

The MCP tunnel stack in Claude Enterprise can do that work. Its proxy, `mcp-proxy`, needs a server certificate from a CA that the tunnel trusts. The stack's setup component can create both the CA and the server certificate. It then adds the CA to the tunnel through the tunnel certificate API, which is in beta, using a setup token from an Owner.

This option applies when neither of the two own-certificate options fits, and its trade-off is that the CA key is in the deployment. The engineer tells the Owner that a setup token is needed, and the Owner creates it on the tunnel's page under **Setup tokens**.